**How should sample problems be laid out so Claude picks up my method?**

*We have a house way of reconciling invoices. I can paste in a few solved cases, but what should each one contain?*

Give every case three parts: the problem, the method to apply, and the expected answer. Putting several examples in a prompt is called multishot prompting, and on current Claude models (including Claude 4.6 and later) these worked examples shape how Claude approaches similar problems inside its own thinking blocks, the content blocks that hold its reasoning. One example might read:

```text
Problem: The invoice total is 120, and the line items are 50, 40 and 20.
Method: Sum the line items, then compare the sum with the stated total.
Expected answer: The items add up to 110, so the invoice is 10 too high.
```

Include several cases in that shape.